**I sent an update request with the values my session already had and saw no `session.updated`. Did the request get lost?**

The missing event doesn't show that. Claude Managed Agents (beta) sends `session.updated` when a session update request changed at least one field, and resubmitting identical values changes nothing.

When the event does arrive, read it as a list of differences. It includes only the fields that changed, so a field that is absent from it was simply not altered by that request. It isn't a full copy of the session. Timing matters as well: updates apply on the next turn, so a turn that is already in progress doesn't pick up the new values.